**How do I configure a slow custom tool so its calls can be async instead of being made from Claude's code?**

Control who calls it with the tool's `allowed_callers` field. Set it as follows in the tool's definition, or leave the field out entirely:

```json
"allowed_callers": ["direct"]
```

Either way, Claude calls the tool directly, and a direct call can be async. This avoids the Messages API 400 error ``a `tool_result` for a call made by a program``, which appears when you send a result with `status: "running"` for a call made through programmatic tool calling, where code that Claude wrote makes the call. Calls of that kind can't be async. Remember that a request with a running or late result also needs an entry for the wait tool in `tools`.